**Protecting environment variables in the Claude Code sandbox**

Claude Code starts sandboxed commands with an environment, and that environment can carry secrets such as API tokens. The setting `sandbox.credentials.envVars` controls what those commands see. It is an array of objects. Each object has a `name`, a `mode` of `"deny"` or `"mask"`, and optionally some fields that refine the masking. The setting is unset by default, so no environment variable is protected until you list it.

The two modes suit different situations. With `"deny"`, Claude Code removes the variable from the environment that sandboxed commands start with. With `"mask"`, it sets the variable to a sentinel, a stand-in value that is specific to the session. The sandbox proxy, which carries the commands' outbound traffic, substitutes the real value on outbound requests, so tools such as `gh` and `npm` keep authenticating.

This configuration uses both modes. It denies `NPM_TOKEN`, masks `GITHUB_TOKEN`, and substitutes the real GitHub token on requests to `api.github.com`:

```json
{
  "sandbox": {
    "credentials": {
      "envVars": [
        { "name": "NPM_TOKEN", "mode": "deny" },
        { "name": "GITHUB_TOKEN", "mode": "mask", "injectHosts": ["api.github.com"] }
      ]
    },
    "network": {
      "tlsTerminate": {},
      "allowedDomains": ["api.github.com"]
    }
  }
}
```

The key is accepted in any settings file: user, project, local or managed. One exception matters for the example above. Claude Code drops `mask` entries found in the project file `.claude/settings.json` and the local file `.claude/settings.local.json`, so the `GITHUB_TOKEN` entry would be discarded there. Arrays from every settings scope that the session loads are merged. When one scope masks a variable and another denies it, Claude Code applies `deny`.